**Q: Am I right that Claude's learning mode asks you questions like a tutor would?**

Yes, that matches how Anthropic describes it for higher education. According to Anthropic, Claude's learning mode works like a good tutor: it asks questions that help you find the answers yourself. Anthropic names a different benefit for each of two groups. Students, it says, develop transferable skills. Faculty get a thinking partner who can hold the thread of a long research conversation. Anthropic presents learning mode under the heading "Designed to strengthen thinking."